**Why Linux apps on Zoom's Video SDK draw their own video**

Anyone who wants Zoom video displayed in a Linux application has to build the renderer, because nothing built in will do it. The SDK passes along uncompressed YUV420 frames, and turning them into a picture is the application's job. That delivery mechanism is called the Raw Data Pipe, and the partner-built Zoom plugin in Anthropic's knowledge-work-plugins repository calls it the only rendering option on Linux. The plugin's guide explains the cause plainly: the Zoom Video SDK for Linux ships without the Canvas API found on other desktop platforms.